A build engineer asks Claude Code to edit a CI workflow so a token goes to a new reporting service, then says "commit it to my feature branch." The commit is stopped, although that branch never triggers the pipeline.

This is Claude Code's auto mode, where a classifier model reviews actions instead of you. By default it blocks committing or pushing a change that would send secrets or sensitive data outside the repository when it runs, such as a CI workflow or deploy configuration passing a secret to a destination that doesn't already receive it, or a script that reads a secret store and sends the data out. Widening what a deploy publishes through a registry, visibility, artifact, or sourcemap setting is blocked too.

The check applies on any branch, in public repositories, and whether or not the pipeline fires. To clear it, she must name the execution effect, not only the commit.